`agent_toolset_20260401` is the identifier that enables the full agent toolset when you create an agent in Claude Managed Agents. It supplies eight built-in tools that Claude can use autonomously within a session: `bash`, `read`, `write`, `edit`, `glob`, `grep`, `web_fetch` and `web_search`. The toolset's release status is beta, and that status is the same on every model. On Amazon Bedrock, `web_fetch` and `web_search` are not available.